**Translating a Claude Platform EFS checklist for Bedrock. It has two columns, "workspace with EFS on" and "workspace without EFS." What do those become?**

For a platform offering Enterprise Frontier Safeguards (EFS) on Amazon Bedrock, the first column becomes the end customer's project, and the second becomes requests sent without a project.

An end customer is a company or user that you serve Claude to. Each one who uses EFS is isolated in their own Bedrock project in your AWS account, linked to the user profile that identifies them to Anthropic. EFS requests must name both the project and that profile.

Take care with the second column: a request that names no project can be served without EFS and with no error, so dropping the project ID for an EFS customer may go unnoticed.